An insurance-claims app stores damage photos and repair estimates on a web server. The developer's plan is to hand Claude a link to each photo, and to upload the policy document once and refer to it by ID in later calls. The app will call Claude through Amazon Bedrock.

Neither part of that plan works on the `bedrock-mantle` endpoint, which is how Claude in Amazon Bedrock serves the Messages API. Two input sources are unavailable there. URL sources, where a request names an image or document by its web address, are not supported for either images or documents. The Files API is not available on that endpoint either.

The developer should rule out both before writing the request code: no photo links as image sources, no estimate links as document sources, and no Files API step for the policy document.